Separating progress lines from the answer in a Claude Messages API stream comes down to checking `event.type` in Python. The loop below labels non-empty `event.thinking` values as status and prints `event.text` as the reply from `claude-opus-5-6`.

```python
client = anthropic.Anthropic()

with client.beta.messages.stream(
    model="claude-opus-5-6",
    max_tokens=16000,
    betas=["thinking-display-titles-2026-12-01"],
    thinking={"type": "adaptive", "display": "titles"},
    messages=[{"role": "user", "content": "Plan a cache rollout in five steps."}],
) as stream:
    for event in stream:
        if event.type == "thinking" and event.thinking:
            print("[status]", event.thinking, end="", flush=True)
        elif event.type == "text":
            print(event.text, end="", flush=True)
```

Those status values are thinking titles, a beta feature that the `betas` entry and `"display": "titles"` switch on through `client.beta.messages.stream`.